Web reading on a self-hosted Claude Managed Agents server is controlled at two levels. One level belongs to each agent: its own web search and web fetch restrictions, unchanged from how they work on the hosted service. The other covers all agents at once, and an operator adds it only if needed. An agent can't be saved when it clashes with this second level, as happens if it lists a disallowed domain. The server-level limits are the `web_tools` settings.